# Briefing: four restricted operations in the Claude Platform Organization API

Anyone automating administration with the Claude Platform Organization API should plan around the four limits below.

**Removing a service account from a workspace needs OAuth.** Delete Service Account Workspace Member is `DELETE /v1/organizations/workspaces/{workspace_id}/service_accounts/{service_account_id}`. Admin API keys are not accepted for it. The caller must present an OAuth access token with the `org:admin` scope, which comes from a workload identity federation rule or from this command:

```
ant auth login --scope org:admin
```

**Groups from an identity provider cannot be renamed.** The name of an RBAC (role-based access control) Group is updated with `POST /v1/organizations/rbac_groups/{rbac_group_id}`. When an identity provider provisioned the group, its source type is `"scim"`, and the API cannot modify it.

**Those groups cannot be deleted while a directory is connected.** The same path with the `DELETE` method, `DELETE /v1/organizations/rbac_groups/{rbac_group_id}`, deletes a group. For a `"scim"` group, deletion via the API is unavailable for as long as a directory is connected.

**Choosing a Plugin version pins it.** Update Plugin, `POST /v1/organizations/plugins/{plugin_id}`, selects which stored version of an organization-owned Plugin members are served. Rolling back to an earlier version is one use. The call pins the served version: uploads made through the API afterward are still stored, yet they no longer change what is served. There is currently no way to undo pinning, in the API or in claude.ai.